**Q: `.claude/settings.local.json` is always ignored by git, right? I was going to create it myself and add a variable only I need.**

It's the right file for that purpose, but the gitignore assumption is only partly true. Variables under the `env` key in `.claude/settings.local.json` apply to you alone and only in that project. The file is gitignored when Claude Code itself saves a setting to it. If you create it by hand, you have to add it to your gitignore yourself.

```json
{
  "env": {
    "BASH_DEFAULT_TIMEOUT_MS": "300000"
  }
}
```

Local settings can't set every variable. `CLAUDE_CONFIG_DIR` and the OpenTelemetry exporter variables are examples of ones they can't set.